**Why Cowork fits a daily briefing**

Cowork, a workspace in Claude, is well suited to a daily briefing that spans several tools. Within it, Claude connects to messaging, task tools and dashboards at the same time. It reads full conversation histories, surfaces discussions the user wasn't part of, and ties dashboard metrics to the threads behind them, then pulls what matters into a single briefing.